**How to turn on tool clearing in the Anthropic Python SDK**

Tool clearing is the Claude API context editing edit that removes older tool results from an agent conversation. These steps enable it at a 150K-token threshold.

1. **Use the beta client.** Context editing needs the `context-management-2025-06-27` flag, and a request that passes `betas` goes through `client.beta.messages.create`. Requests without `betas` use `client.messages.create`.

2. **Add the edit with a trigger.** Here `MODEL`, `TOOLS` and `messages` hold your model ID, tool definitions and conversation.

```python
r = client.beta.messages.create(
    model=MODEL,
    max_tokens=2048,
    tools=TOOLS,
    messages=messages,
    betas=["context-management-2025-06-27"],
    context_management={
        "edits": [
            {
                "type": "clear_tool_uses_20250919",
                "trigger": {"type": "input_tokens", "value": 150_000},
                "keep": {"type": "tool_uses", "value": 1},
            },
        ]
    },
    cache_control={"type": "ephemeral"},
)
```

3. **Understand when it acts.** The trigger is a token threshold. After the conversation crosses it, the API clears the older matching blocks before the model receives the request.

4. **Expect a delay.** With the value at 150K, a bulky result that leaves the conversation just under the line is not dropped on arrival. It remains for a few turns, and the edit fires once further results carry the total over 150K.

5. **Keep the threshold high.** Every clear invalidates the prompt cache from the edited position forward. A low trigger means frequent clears and therefore frequent invalidations, so pick a value at which clearing is an occasional event.